**Glossary: terms for tool calls that wait on a self-hosted worker**

These entries cover Claude Managed Agents, a beta feature used with the `managed-agents-2026-04-01` header, when sessions run on self-hosted sandboxes. A worker is the process on your own host that claims a session's work from the environment's queue.

**Wrapped MCP server.** An MCP server that a tool call reaches through an MCP client. That client may or may not have a timeout set.

**Backstop.** The limit that ends a hung call to a wrapped MCP server when the MCP client has no timeout of its own. Once it fires, the call becomes an error tool result. Which limit plays this role depends on the SDK language.

**Tool call limit.** A limit that belongs to the worker. In the Python and Go SDKs it is 325 seconds, and it is the backstop for those two languages.

**MCP SDK default request timeout.** The backstop in the TypeScript SDK. It fires after about a minute. Because TypeScript relies on this timeout while Python and Go rely on the worker's tool call limit, an identical hang produces its error result sooner in TypeScript: about a minute instead of 325 seconds.

**`requires_action`.** A stop reason that a session can carry while its status is `idle`. When a custom tool call never returns, this state has two explanations: the call needs your tool confirmation, or no worker or client serves the tool.

**Tool confirmation.** Your confirmation of a tool call that requires one. A custom tool call that needs it can leave the session `idle` with `requires_action`, which from the outside looks like a call that never returns.